**Returning to the same sandbox from Python**

Getting a follow-up Claude API call into the sandbox that an earlier call used takes one value: the ID found at `response1.container.id` on the earlier response. The follow-up still declares the code execution tool in `tools`, but the ID does not go there. The Python SDK accepts it as the top-level `container` argument. Reuse works only within 30 days of the container's creation.

```python
container_id = response1.container.id

followup = client.messages.create(
    model="claude-opus-5-6",
    max_tokens=4096,
    container=container_id,
    tools=[{"type": "code_execution_20250825", "name": "code_execution"}],
    messages=[{"role": "user", "content": "Show the contents of '/tmp/number.txt'"}],
)
```